A QA engineer won't approve an unattended review agent until she has seen it fail, and she doesn't want to wait for a real breakdown. The Claude Cookbook's scheduled repository reviewer (Python Claude Agent SDK) forces a failure by running a fresh full review under `max_turns=1`, a turn cap that one full review cannot fit:

```python
await run_review(
    repo=REPO_DIR,
    label="induced",
    prompt=FIRST_PROMPT,
    schema=FIRST_REVIEW_SCHEMA,
    max_turns=1,
)
```

`run_review` is the recipe's helper for one review. The run ends with a terminal error result, which the SDK raises as `ResultError`, with subtype `error_max_turns` and terminal reason `max_turns`. The notebook's `except` block prints the failure line, and no completion line appears. The recorded output was:

```
REVIEW-CYCLE-INCOMPLETE stage=induced subtype=error_max_turns reason=max_turns cost_usd=0.0032
```

The failed run still consumes cost, which the line reports.